A security lead named Tomás has been told that his usual admin key can't manage his organization's federation rules on the Claude API. He asks a colleague where the right credential comes from.

There are two routes to it. The federation rule endpoints of the Claude API take an OAuth access token with the `org:admin` scope, and that token comes either from a command-line login or from a workload identity federation rule. For the first route, Tomás runs:

```
ant auth login --scope org:admin
```

The `--scope org:admin` part requests the scope that these endpoints check for. On the second route, a workload identity federation (WIF) rule yields the token. Either one satisfies endpoints such as `POST /v1/organizations/federation_rules`, while an Admin API key is refused by all of them.